Two days before a review, a designer at a ticketing company needs a clickable demo of a checkout flow and dreads drawing each screen variation by hand.

That chore is what Nate Parrott, the Anthropic product designer who built Claude Design, contrasts with his tool. In traditional design tools, he says, a click-through prototype means mocking up every state of every screen and wiring them together by hand. In Claude Design the steps are shorter: "you hand Claude your assets and say: make it work." Every artifact it delivers, meaning each piece of output such as a prototype, has a link that can be shared the way a doc is shared, so the designer could send the checkout demo to her reviewers as a link. Parrott reports that when he shared his small internal prototype with the team, Anthropic's product designers picked it up immediately for interactive prototypes.